**`connect` or `events stream`? Both seem to watch a Managed Agents session, so how do I pick?**

Decide by who is at the other end. `ant beta:sessions connect` is for a person at a keyboard: it needs an interactive terminal, with `--web` (the locally served browser viewer) as the only exception. A script should use the `ant` CLI's event commands, with `ant beta:sessions:events stream` to follow the session and `ant beta:sessions:events send` to message it:

```sh
ant beta:sessions:events send --session-id "$SID" \
  --event '{type: user.message, content: [{type: text, text: "Summarize X"}]}'
```

Order matters in the scripted version. The stream delivers only events emitted after it opens, so open it before you send, or early events can be missed.